**Design note: carrying MCP log messages from tool to user**

*Scope.* This note covers log messages in a project that uses the Python MCP SDK for both its Model Context Protocol (MCP) server and its client. A log message here is a short status text that a tool sends to the client before it has finished running.

*Sending.* The tool function uses its context object and awaits `context.info()` with the text to send:

```python
await context.info("About to do research...")
```

*Receiving.* On the client, an async logging callback handles the message. It receives a `LoggingMessageNotificationParams` object and finds the logged text in the `data` attribute:

```python
async def logging_callback(params: LoggingMessageNotificationParams):
    print(params.data)
```

Paired with the call above, this callback prints "About to do research..." while the tool is still at work.

*Display by front end.* The `print` call fits a CLI application, where writing messages and progress to the terminal is enough. Other front ends replace that line. A web application has to get the update to the browser, and WebSockets, server-sent events or polling all serve that purpose. In a desktop application, notifications feed the status displays and progress bars of the UI.

*Room to omit.* Nothing obliges a front end to show log messages. MCP logging and progress notifications are optional user experience enhancements, meant to help people understand what is happening during long-running operations. Each front end may disregard them altogether, surface only some types, or present them in its own way. The project can therefore ship its terminal client with printed logs and decide separately what a web or desktop version displays.